**`--output-format stream-json --verbose`**

`--output-format stream-json` switches the output of `claude -p`, Claude Code's single-prompt mode, to streaming JSON, which exposes an MCP tool call itself instead of only Claude's summary of it. The option needs `--verbose` alongside it. This run shows the call to the `roll_dice` tool on an MCP server registered as `quickstart`:

```bash
claude -p "Roll three 20-sided dice using the quickstart server and tell me each roll and the total." \
  --allowedTools "mcp__quickstart__roll_dice" \
  --output-format stream-json --verbose
```